**Leftover session folders filling a runner's disk**

Marek looks after a build machine that runs Claude Code sessions for his team. Its disk keeps filling with folders from sessions that finished days ago, and he has a nightly script that deletes them by age.

Claude Code 2.1.268 (September 10, 2026) added a flag to the self-hosted runner that handles this cleanup:

```bash
claude self-hosted-runner --remove-session-state
```

With `--remove-session-state`, the runner deletes each session's per-session directories under `<base-dir>/_sessions/` when that session ends, where `<base-dir>` stands for the runner's base directory.

The flag was off by default, so upgrading alone does not start the deletion; Marek has to add it to the command that launches the runner. The cleanup is tied to the end of each session, unlike his age-based script, so a session's directories are gone once it finishes.